**Unified Claude in Claude Desktop on 3P**

Unified Claude is on by default in current versions of Claude Desktop on third-party (3P). It brings tasks with it: they are on even in a deployment where `coworkTabEnabled` is `false`. While Unified Claude is on, a message that the user sends from the home screen starts a task. There is an exception for some devices that run an earlier version of Claude Desktop, where the same message starts a Chat conversation instead.